Position and timing both matter when a system message is used to change a Claude model's effort level, the Claude API setting with cost-quality tradeoffs. A developer has to know where the message belongs, when the new level starts to apply and how long it lasts. Support also depends on the platform and the model, the request needs a beta header, and there are errors and restrictions to account for. All of this belongs to per-message effort, specified at `https://platform.claude.com/docs/en/build-with-claude/effort-per-message.md`.